**Resumable Messages helpers and the interfaces they act on**

The auto-resume helper for Resumable Messages (Claude API, beta) continues paused turns, and its name and the beta messages interface it applies to depend on the Anthropic SDK:

| SDK | Helper | Interface |
|---|---|---|
| Python | `BetaAutoResumeMiddleware` | `client.beta.messages` |
| TypeScript | `betaAutoResumeMiddleware()` | `client.beta.messages` |
| C# | `BetaAutoResumeHandler` | `client.Beta.Messages` |
| Go | `betaresumption.WithResumes()` | `client.Beta.Messages` |
| Java | `BetaAutoResumeInterceptor` | `client.beta().messages()` |
| Rust | `beta_max_resumes()` | `client.beta().messages()` |

In PHP, automatic resuming applies to requests through `$client->beta->messages`.